`/hiring-review`, the offer-letter review skill in the employment-legal plugin of Anthropic's claude-for-legal GitHub repository, does not research a new jurisdiction in depth on its own. A new jurisdiction is a state or country missing from the jurisdiction table in the plugin's CLAUDE.md. In that case the skill flags that research is needed, and it uses the `wage-hour-qa` skill or outside counsel to fill in the gap.